**Accepting or rejecting a request for a higher spend limit**

Code that decides on a spend limit increase request has to handle two result types. Rejecting it yields a `SpendLimitIncreaseRequest`, whereas accepting it yields an `IncreaseRequestApproveResponse`. Both decisions are `POST` requests to `/v1/organizations/spend_limit_increase_requests/{spend_limit_increase_request_id}` with a final segment of `/deny` or `/approve`. The Anthropic Rust SDK names them `deny(IncreaseRequestDenyParams)` and `approve(IncreaseRequestApproveParams)` and places them on `client.organization().spend_limits().increase_requests()`.

```rust
// params: IncreaseRequestApproveParams -> IncreaseRequestApproveResponse
client.organization().spend_limits().increase_requests().approve(params).await;
```